A release engineer reviewing packaging docs wants a one-line check that a schema file linked from them is still reachable, without downloading and reading the whole thing.

For the MCPB manifest schema, the mcp-server-dev plugin in Anthropic's claude-plugins-official repository already has one. MCPB is the bundle format that the plugin's `build-mcpb` skill uses to package a local stdio server with its runtime, and the plugin pins its manifest schema at v0.4, last verified in 2026-03. The `build-mcp-server` skill's `versions.md` checks it with:

```bash
curl -sI https://raw.githubusercontent.com/anthropics/mcpb/main/schemas/mcpb-manifest-v0.4.schema.json | head -1
```

The `curl -sI` part fetches only the headers of `mcpb-manifest-v0.4.schema.json` from the main branch of `anthropics/mcpb`, and `head -1` keeps the first line of that output. The engineer reads that single line to see how the request for the schema file was answered.